**A small upgrade that broke the build**

After a routine dependency update, a developer's invoice-parsing service stops compiling with a type error. Only the minor version number of `@anthropic-ai/sdk` changed, so he expected nothing to break.

The Anthropic TypeScript SDK generally follows SemVer (semantic versioning) conventions, but it may release three kinds of backward-incompatible change in minor versions:

1. Changes that touch only static types and do not break runtime behavior.
2. Changes to library internals that are technically public yet are not intended or documented for outside use.
3. Changes that are not expected to affect the vast majority of users in practice.

A compile-time type error could fall under the first kind, in which case he adjusts his types and the runtime behavior is not broken. He should also check whether the service imports undocumented SDK internals, since the second kind allows those to change in a minor release.